`code_execution_20260521` is the latest version of the code execution tool on the Claude API, the tool that lets Claude run Bash commands and manipulate files in a sandboxed container. It is one of three current versions. The other two are `code_execution_20250825` and `code_execution_20260120`. Each version builds on the one before it, and every model that supports the tool accepts all three type strings.